Input and output types for Claude Opus 4.5 are summarized as "text and images → text". On the input side, the model accepts two kinds of content, text and images. On the output side, it returns text. Images therefore appear only on the way in. Claude Opus 4.5 is deprecated on the Claude API and retires on January 22, 2027.